Starting from an old snippet in a team wiki, a developer builds a circuit design helper on Claude Opus 4.8 (`claude-opus-4-8`). The first call comes back as a 400 error. The snippet contained this line:

```python
thinking={"type": "enabled", "budget_tokens": 10000}
```

This is manual extended thinking, the legacy way to give Claude a token target for its reasoning. Claude 4.7 and later models don't support it, and the Claude API answers such a request with a 400 error. No other `budget_tokens` value changes that result.

The replacement is adaptive thinking, in which Claude determines when and how much to think. Set `type` to `adaptive`, drop the budget, and steer depth with `effort` inside `output_config`. Corrected for the Python SDK:

```python
import anthropic

response = anthropic.Anthropic().messages.create(
    model="claude-opus-4-8",
    max_tokens=16000,
    thinking={"type": "adaptive"},
    output_config={"effort": "high"},
    messages=[{"role": "user", "content": "Size a filter for this 5 V rail."}],
)
```